No self-service undo exists for linking a Google Cloud project, so an admin preparing Enterprise Frontier Safeguards (EFS) for end customers begins by checking the signed-in Anthropic organization. The task, part of the beta platform setup on Claude models on Google Cloud (Google managed), needs the project ID and a way to run the gcloud commands displayed on screen. After running them, the admin clicks **I've granted access**, picks **Customer use** and clicks **Verify**. All of this happens under **Linked accounts** > **Link account** > **Google Cloud** in the Verification Portal (portal.anthropic.com).